**Deprecated Admin API surface for MCP tunnels**

The deprecated Admin API surface is the earlier way of managing MCP tunnels on Claude Platform (research preview). It continues to work during a migration window. Migrating means changing three values:

| Item | Deprecated | Replacement |
| --- | --- | --- |
| Path | `/v1/organizations/tunnels` | `/v1/tunnels` |
| Beta header | `mcp-tunnels-2026-05-19` | `mcp-tunnels-2026-06-22` |
| Token scope | `org:manage_tunnels` | `workspace:manage_tunnels` |

The new scope is set on the Workload Identity Federation (WIF) token.